**What ninety minutes will actually cover**

Before approving time away from the desk, a security operations manager named Grace wants to know the agenda. She has sat through sessions that were all slides and no practice.

Anthropic's "Cyber at the Frontier, Level 1" workshop is organized in five parts:

1. See what changed: how attackers use AI agents today, why the patch window is now hours, and what AI can and can't do for defenders.
2. Know what you have: build a systems inventory with Claude.
3. Threat model first: let Claude interview you and draft a short threat model.
4. Find and fix: walk through the Claude Security plugin in a guided browser simulation.
5. Plan your first hour: build a first-hour incident response plan with clear owners.

The first part explains the change, and the other four are hands-on work with Claude, which answers Grace's concern.